A data engineer's progress log occasionally misses a status change, because her code looks for the task's identifier under a single key. In the Python Claude Agent SDK, a streamed `ToolUseBlock` carries the raw input that the model emitted. Claude Code maps `id` or `task_id` to `taskId` before executing the call, but the stream never shows that repair. She should try all three names, take the new status from `status`, and take a new task's title from `subject`:

```python
if block.name == "TaskCreate":
    print(f"+ {block.input.get('subject', '')}")
elif block.name == "TaskUpdate" and block.input.get("status"):
    task_id = (
        block.input.get("taskId")
        or block.input.get("id")
        or block.input.get("task_id")
    )
    if task_id:
        print(f"  {task_id} -> {block.input['status']}")
```

These blocks appear by default only on Claude Opus 4.7, Claude Sonnet 4.6, Claude Haiku 4.5 and earlier models (Claude Code v2.1.268 and later). Other models need an opt-in such as `env={"CLAUDE_CODE_ENABLE_TODO_TOOLS": "1"}`.